**Needing more than one state scope in an MCP conversation**

One scope per connection is all an MCP session ever supplies. A workflow that wants several scopes, sharing some and isolating others, exceeds that limit. Reproducing a session takes just one identifier created by the model at the beginning of the conversation, but a session cannot reproduce everything a set of identifiers allows. That asymmetry is the expressiveness case for explicit IDs, also called state handles, in SEP-2567, the Model Context Protocol proposal created 2026-03-11.